Two of the reports that Priyanka has saved for her catering business run every week. When she writes "run the weekly one," either could be the one she means.

For this situation, the report-builder skill in Anthropic's small-business plugin gives Claude a narrow instruction. If two or more saved reports plausibly match a request, Claude lists them by name and asks which is meant: "one short question, not a re-interview." Both definitions already exist, so all that remains is for Priyanka to pick one.

The opposite case has its own rule. Should she ask for something that matches no saved report at all, Claude treats the request as a new report and goes to Step 2 of the skill's workflow.